A proxy that strips the `User-Agent` header does not necessarily stop Anthropic from counting usage of self-hosted Claude Managed Agents. The request body of a model call can hold a second marker, usable wherever the call reaches Anthropic. The field is `metadata.user_id` and the value is the label `cma-server`. Since all servers share that one label, it says nothing about which deployment, users or sessions are involved.